The route planner for a school-bus depot calls a mapping tool that can take a while to answer. Its developer thought the wait was a handy moment to shrink the conversation, so the app asks the Claude API for a summary right after the assistant requests the tool. Those requests are rejected.

The app uses on-demand compaction (beta `compact-2026-09-04`), in which a request with `"compaction": {"type": "summarize"}` returns a signed `compaction` block summarizing the messages it carried. The API rejects such a request when its last assistant turn is still waiting on a tool result.

The order has to change. The planner first lets the mapping tool finish and sends its result in a normal request. It then issues the compaction request with exactly the `messages` of a request already sent, in which no tool call from the last assistant turn is left unanswered.